**Q: `Join()` came back with `SDKERR_SUCCESS`, so my Linux Zoom bot is in the meeting now, isn't it?**

Not yet. In the Linux Meeting SDK bot example from the partner-built Zoom plugin (`anthropics/knowledge-work-plugins`), that return value only shows the call succeeded. The bot next waits for the SDK's `onMeetingStatusChanged` callback to report the outcome. The example notes that implementation depends on your callback handling, and shows the typical approach: a mutex and a `std::condition_variable` whose `wait_for` is bounded by `join_timeout_ms` (default 30000). The callback sets the two flags checked here.

```cpp
std::unique_lock<std::mutex> lock(callbackMutex);
bool success = callbackCV.wait_for(
    lock,
    std::chrono::milliseconds(config.join_timeout_ms),
    [this]{ return joinSuccessful || ownerNotPresentError; }
);
return success && joinSuccessful;
```